**Q: Data-driven attribution is supposed to be the most accurate model, so it should work fine even though we only get a small number of conversions. Or am I missing something?**

You are missing the volume requirement. The performance-report skill in Anthropic's marketing plugin does list data-driven attribution as the most accurate representation, and the model assigns credit algorithmically based on conversion patterns. Its limitation is that it requires significant data volume. The skill's guidance puts it specifically: data-driven attribution needs high conversion volume to be statistically meaningful. With few conversions that condition is not met. For teams with no model in place, the skill recommends starting with last-touch attribution.